**Briefing: data tables, projects, folders and credentials in the n8n plugin for Claude**

*What the plugin is.* "Access and run your n8n workflows" is how the Claude marketplace summarizes its n8n listing, found at claude.com/marketplace/plugins/n8n. The longer description is broader than that line. It says that users can talk to their n8n instance directly from Claude, create and test automations, and search and manage resources like workflows, data tables and projects. This briefing covers the tools for data tables, projects, folders and credentials.

*Data tables.* Seven tools manage n8n data tables, and their names show the level at which each one works:

- Whole tables are covered by `search_data_tables`, `create_data_table` and `rename_data_table`.
- Columns are covered by `add_data_table_column`, `delete_data_table_column` and `rename_data_table_column`.
- Rows have a single tool, `add_data_table_rows`.

Renaming appears twice in this set, once for a table and once for a column. The one data table tool with "delete" in its name applies to a column.

*Projects and folders.* Each has one search tool. Projects are searched with `search_projects`, and folders are searched with `search_folders`.

*Credentials.* The plugin includes `list_credentials`, which lists credentials. Its name uses the verb "list", whereas the tools for projects, folders and data tables use "search".

*Summary.* Among these four resource types, data tables have the largest set of tools, with seven. Projects, folders and credentials have one tool each in the n8n plugin's tool list.